Maintaining the Model Context Protocol (MCP) Python SDK, the TypeScript SDK or an SDK in any other language is not a task for the group that builds the new MCP inspector. The same holds for MCP server implementations and for the core MCP specification itself. All three areas are declared out of scope by the Inspector V2 Working Group.